**Q: Which compliance certifications does Anthropic hold? I'm looking at Claude for Work and the Anthropic API.**

For its commercial products, which include Claude for Work and the Anthropic API, Anthropic maintains four compliance credentials:

- A HIPAA-ready configuration, with a BAA available
- ISO 27001:2022, for Information Security Management
- ISO/IEC 42001:2023, for AI Management Systems
- SOC 2 Type I & Type II

You can read more about each one, and request copies of the compliance documentation, through Anthropic's Trust Portal. This list is given for commercial products. The consumer plans, such as Claude Free, Pro and Max, are addressed separately, and that includes accounts on those plans when they use Claude Code.